# Memory aid: deriving Claude Fable 5.2 prices from one number

Claude Fable 5.2 and Claude Mythos 5.2 share a price list, and all of it can be rebuilt from the base input price of $8 USD per million tokens (MTok).

| Item | Multiple of $8 | Price per MTok |
| --- | --- | --- |
| Base input | 1 | $8 |
| 5-minute cache write | 1.25 | $10 |
| 1-hour cache write | 2 | $16 |
| Cache read | 0.025 | $0.20 |
| Output | 5 | $40 |

A cache read means either a cache hit or a cache refresh, and both carry the $0.20 price.

Two processing options scale the input and output rows. Batch processing halves them, to $4 for input and $20 for output. Fast mode doubles them, to $16 for input and $80 for output.

Some figures coincide and are easy to mix up. The amount $16 is both the 1-hour cache write price and the fast mode input price. The amount $10 is the 5-minute cache write price on the 5.2 models and also the base input price on Claude Fable 5.1 and Claude Mythos 5.1.

Those earlier models charge $10 per million input tokens and $50 per million output tokens, so the 5.2 models cost 20 percent less on both. The cache read multiplier did not move: Claude Fable 5.1 and Claude Mythos 5.1 also use 0.025 times their base input price. That multiplier is stated here for these four models only, since cache read pricing differs by model.